A network engineer has restricted outbound traffic to a short list of approved services and is asked whether that alone stops a hijacked AI coding tool from sending data out. Her control is called egress allowlisting at the network layer, and Anthropic's "The enterprise guide to securing coding agents," dated November 23, 2026, lists it as the way organizations handle data exfiltration today. The guide describes two things that change with an agent. First, a compromised agent can send data out through services the allowlist already permits; if github.com is allowed, for example, the agent can push to a repository the attacker owns. Second, unlike traditional malware, a compromised agent can try multiple routes that the attacker doesn't have to define in advance.